Rosa runs a candle shop and has just connected her online store and her payment processor to Claude. She wonders whether the monthly promotion advice she relies on will now arrive in some new format that she has to relearn.

It will not. In Anthropic's Small Business plugin, kept in the GitHub repository anthropics/knowledge-work-plugins, the content-strategy skill produces a sales brief, a short recommendation on what to promote. A reference file for that skill, titled "More sources", adds Shopify and Stripe as data sources. Shopify supplies product-level detail, and Stripe supplies subscription and recurring revenue where a business has it. The file describes the change as "More signal behind the brief" and says the brief itself is unchanged in shape. Rosa's advice draws on more data and keeps the layout she already knows.